A solar installer set up a connection between Claude and its site-survey database long ago and hasn't touched the deployment since. Now the client component's log says that the software is too old.

In MCP tunnels for Claude Enterprise, the tunnel client logs `is below minimum supported version`. The usual fix is to upgrade to the latest release. One case takes another path: a research preview tunnel on a release before 3.0.0 follows the Upgrading from research preview procedure.

To learn which case applies, an Owner opens the tunnel's page from **Organization settings > Tunnels** in claude.ai. A research preview tunnel shows a **Beta** badge or **Beta token**, or has no **Connect tokens** section. The developer then checks whether the installed release is earlier than 3.0.0.